**Decision guide: settings that loosen Anthropic Sandbox Runtime**

Anthropic Sandbox Runtime (`srt`) starts processes with minimal access and lets the user open only what is needed. Four settings trade security for compatibility, and each has its own condition for use.

**Does the command need a local Unix socket?** Unix sockets are local inter-process communication channels, and `allowUnixSockets` grants access to them. The setting can inadvertently expose powerful system services and lead to sandbox bypasses. Allowing `/var/run/docker.sock`, for instance, effectively grants access to the host system through the Docker socket. Consider each socket carefully before allowing it.

**Is `srt` running on Linux inside Docker without privileged namespaces?** The `enableWeakerNestedSandbox` mode makes it work there. It considerably weakens security, so use it only when additional isolation is otherwise enforced.

**Must a Go program on macOS verify TLS certificates?** Go does this via the macOS Security framework, which needs `com.apple.trustd.agent`, and `enableWeakerNetworkIsolation` restores that access. The trustd service then becomes a potential path for data exfiltration. Turn the option on only when Go TLS verification is required, for example when `httpProxyPort` is used with a MITM proxy and a custom CA.

**Must a command on macOS open URLs or applications?** Only a genuine need of that kind justifies `allowAppleEvents`. With it on, a sandboxed command can start any application without a user prompt, and that application runs wholly outside the sandbox. Code-execution isolation is removed at that point, not reduced.